Progress updates in async tools on the Claude Messages API have a cost: each one takes a request and a response from Claude. A progress update is a late `tool_result` block with `status: "running"` that reports partial output from a slow tool call. Because of that cost, an application should gather whatever output the tool produces between one request and the next, and deliver it as a single `tool_result` block. If a build prints several lines during that interval, they all go into the `content` of one block for that call.